**Permissions for looking up models on Claude Platform on AWS**

*I'm new to this. My app shows a list of models and then fetches details for the one a user picks. What does my AWS role need?*

Two IAM actions, one per route. Claude Platform on AWS authorizes API calls through AWS IAM actions in the `aws-external-anthropic` namespace. The list call, `GET /v1/models`, requires `aws-external-anthropic:ListModels`. Fetching one model by its ID, `GET /v1/models/{id}`, requires `aws-external-anthropic:GetModel`. Because your app does both, grant both; permission to list does not cover the single-model lookup.

In CloudTrail, AWS's audit log, these two actions are Data events, the class used for high-volume, data-plane operations, as opposed to Management events for control-plane operations.